An operations developer at a wholesale distributor keeps a fragile script that clicks fixed screen positions to enter orders into an old desktop program. Every layout change breaks it, and she wants Claude to operate the program instead.

The fitting feature on Claude Platform is computer use, the capability for having the model work a computer's interface. Claude Opus 4.8 supports it under two identifiers:

- the `computer_toolset_20260801` toolset
- the `computer_20251124` tool version

Both are supported on Claude Opus 4.8, so she can build the replacement on either one. The images she sends also need a resolution. The maximum for this model is 2576px / 3.75MP, and Anthropic's internal testing found that 1080p balances performance and cost well.